A Flutter developer building on the Zoom Video SDK who wants to know where SDK events should go is advised to route them through a single reducer or state manager, with the event listener bound early on. That advice comes from the "Event Handling Pattern" example in the video-sdk skill of the Zoom plugin, a partner-built Claude plugin found in the anthropics/knowledge-work-plugins repository on GitHub.